**After answering the metrics question in `/claude-api build-eval`, I want to double-check what got saved. Where do my choices end up?**

Open `_state.json` and look at `perf_fields`. In an eval built with `/claude-api build-eval`, that field holds the side-channel metrics you picked, meaning the per-case measurements tracked besides output quality. The menu covers output length, tool-call count, whether the model refused, whether it hit `max_tokens`, format adherence for structured output, cost and latency.

If you chose latency and tool-call count for your Claude app, those are the metrics that `perf_fields` represents, and the ones you passed over are absent. The field controls what gets displayed: picked metrics become columns in the report's full viewer and in hillclimb's status table.